Some organizations running Claude Desktop on third-party (3P) have model IDs that include none of the words "opus", "sonnet", or "haiku". Their administrator marks the model meant for skill scanning, which checks user-added skills and plugins for malicious content, with one of those values on its `inferenceModels` entry. A side effect is that tasks and Code sessions then use the marked model as the stand-in for that tier. The setting that holds the value is `anthropicFamilyTier`.